When an evaluation cannot connect to the MCP server, the check depends on the transport in use. A STDIO run calls for verifying the command and its arguments (`-c` and `-a`). An SSE or HTTP run calls for confirming an accessible URL and correct headers (`-u` and `-H`). Any API keys that are required should be present in environment variables or headers. This advice on connection errors comes from the evaluation guide for `evaluation.py` in the mcp-builder skill of Anthropic's anthropics/skills repository.